**Troubleshooting: finding the right lesson in "Claude with Google Cloud's Vertex AI"**

Each entry describes a problem and names the lessons to review in the Claude Academy course "Claude with Google Cloud's Vertex AI".

**Problem: your prompts are vague or poorly organized.**
Review the Prompt engineering techniques module. Its lessons are on being clear and direct, being specific, using XML tags for structure, and providing examples.

**Problem: you have no test data or grading method for a prompt.**
The Prompt evaluation module has a lesson on generating test datasets and another on running the eval, which is short for evaluation. It also lays out a typical eval workflow and teaches two grading approaches, one model-based and one code-based.

**Problem: you are unsure how to define a tool or return its results.**
Open Tool use with Claude and revisit tool functions, tool schemas, handling message blocks and sending tool results. For longer exchanges, see the lessons on multi-turn conversations with tools and on using multiple tools. The batch tool, tools for structured data, the text edit tool and the web search tool each have a lesson in this module.

**Problem: you cannot find "Defining tools with MCP" in the tool use module.**
That lesson is in the Model Context Protocol (MCP) module, along with MCP clients, project setup, the server inspector and implementing a client. The module also teaches defining resources, accessing resources, defining prompts and using prompts in the client. An MCP review and a 5-minute quiz, number seven of the course's nine, close it.